**Q: I'm writing an MCP client. How do I tell the authorization server which service the token is for, and is that optional?**

Send the `resource` parameter, and it is required. The Model Context Protocol (MCP) authorization specification (2026-07-28) says MCP clients MUST implement and use `resource` as defined in RFC 8707, Resource Indicators for OAuth 2.0, to state explicitly the target resource a token is being requested for. It belongs in both authorization requests and token requests. The requirement matches the recommendation in RFC 9728 Section 7.4. Its purpose is to bind access tokens to their intended resources so they cannot be misused across different services. That binding takes effect when the authorization server supports the capability.